**My understanding is that the Fitch Solutions plugin for Claude is pitched at regulated settings. Have I got that right?**

That matches how the plugin describes itself. Its listing in the Claude marketplace says it is "Built for regulated environments with enterprise-grade authentication and entitlement controls." Two kinds of control are named there: authentication and entitlements. The listing also uses the word "governed" for the single MCP connection through which the Fitch Solutions plugin provides Fitch Ratings credit research and data, CreditSights intelligence, and BMI country and sector risk analysis. These descriptions are the listing's own claims about the plugin.